Claude can build on its earlier thinking in a conversation when the app returns that thinking along with the next message. That thinking travels in thinking blocks, one of the common kinds of piece in a Claude API reply, and on Claude Opus 5.6 they appear empty by default while carrying encrypted content. The practice that preserves them is to keep each block of the reply in the conversation history just as it arrived, with no exception for the empty-looking ones.